An engineer on a log-analysis product notices that several of the agent's scripts vanished right after he answered a pending approval. The scripts had produced lots of output that the agent hadn't read, and the session had reached its spending limit.

In Claude Managed Agents (beta, header `managed-agents-2026-04-01`), the server can pause scripts in a session with async tools because the agent has a lot of unread output. At the cap of the session budget, it ends those paused scripts once none of that thread's calls runs or waits on you. His answer, and the result that followed, left the thread with no such call.

The fix is a matter of order. Raise or remove the session budget before any of that thread's open calls gets a result. When a call waits on you, change the budget first and answer the call afterward.